**Our company runs Claude Desktop through Amazon Bedrock. I heard the combined chat and Cowork experience is still something we'd have to opt into. Is that right?**

No. Anthropic's Claude changelog announced that unified Claude, the mode that combines chat and Claude Cowork in one message box, became generally available and is on by default for organizations like yours. The default applies to current versions of Claude Desktop, and it covers organizations that use any of three third-party clouds: Amazon Bedrock, Google Cloud, or Microsoft Foundry. On a current version through Bedrock, no opt-in step is needed.